A QA engineer wrote a thorough, multi-paragraph explanation of when his regression procedure applies, saving the main scenario for the final sentence. Claude misses that scenario, even after he enlarged the overall space allowed for such summaries.

His procedure is a Claude Code skill, and the text sits in its `description` and `when_to_use` fields. In the skill listing, the names and descriptions that Claude Code loads into context, each entry's combined `description` and `when_to_use` text is capped at 1,536 characters regardless of budget. Raising the listing budget therefore doesn't lift this per-skill limit.

The direct fix is to trim both fields and put the key use case first. If he really needs longer entries, the cap is configurable with the `skillListingMaxDescChars` setting. He moves the main scenario into the opening sentence and cuts the rest down.